The minimum deprecation window, defined for the Model Context Protocol (MCP) by SEP-2596 (created 2026-04-17, Final), is the number of months a feature MUST remain Deprecated before it is eligible for removal. Each deprecation SEP specifies the number, and it is at least twelve. Counting begins at the release of the specification revision that first marks the feature Deprecated; the date the deprecation SEP reaches Final does not start it. The twelve-month floor MAY be shortened for an active security risk with Core Maintainer approval, but never below ninety days.